A treasury analyst at a regional bank keeps a separate spreadsheet for each liquidity measure she tracks. She already works with Claude and wants to know whether a single add-on spans that whole range.

Pyvar Liquidity Risk is a plugin listed in the Claude marketplace that offers 40 liquidity-risk functions. Its listing sums them up as "40 functions: LCR, NSFR, HQLA, cash flow, ILAAP, intraday, LiqVaR". LCR is the liquidity coverage ratio, NSFR the net stable funding ratio, HQLA stands for high-quality liquid assets, and ILAAP for the internal liquidity adequacy assessment process. Cash flow, intraday liquidity and LiqVaR complete the seven areas named.

She can compare those seven areas with her spreadsheets to see how much of her work the plugin matches. The listing is at claude.com/marketplace/plugins/pyvar-liquidity-risk, and its Add to Claude button opens in a new tab.